**Marketplace validation and the read limit**

Marketplace validation, the Plugins API check of marketplace content before a Claude Enterprise organization connects it, is subject to two limits. It counts toward the read limit of 300 requests per minute per organization, which also covers every `GET` endpoint of the API. It additionally has a dedicated limit of 10 requests per minute, shared by both validation endpoints (`validate_repository` and `validate_archive`). The server checks both limits before it reads the request body.